**Which cells in the annual chart stay empty**

An online language school on Claude Enterprise charts staff use of Claude month by month. Recording was switched off for part of August, and the developer is deciding whether to label that stretch "pending" or "no data."

"No data" is correct for two kinds of information. While the Compliance API is off, new Activity Feed activity isn't recorded, and, for Claude Enterprise organizations, local session transcript content isn't captured. Neither was stored during that time, so turning the Compliance API back on cannot bring them back; recording and capture resume only from the moment it is re-enabled.

The chart should mark the August stretch as permanently missing for both series. July's figures are safe on the Activity Feed side, because events recorded before the switch-off aren't deleted.